Priya runs a small event-planning agency and spends her mornings switching among browser tabs: one for email, one for her calendar, one for client documents. She would rather handle all of it in the conversation she already has open with Claude. The Google Workspace connectors do this. They link Gmail, Google Calendar, and Google Drive to Claude, so Claude can search and send her email, manage her calendar, work with her documents, and save files without her leaving the chat. All users on Claude and Claude Desktop can use them. One condition applies if her agency is on a Team or Enterprise plan: an Owner or Primary Owner has to enable the connectors at the organization level first, and only then can individual staff members authenticate with their own Google accounts.